Forty to sixty rows is the target size for a small business prospect list, with a reason to call on every row, the rows ordered by score, and a note on which companies were dropped and for what reason. The alternative to avoid is scraping every company in the category within 50 miles and delivering 512 rows. Qualifying prospects is the very work the owner wanted to hand off, and a list that long returns it to them, so it gets opened once and abandoned. Claude receives this guidance from lead-finder, a skill in Anthropic's Small Business plugin.